# Troubleshooting: a streamed block is missing or its output appears twice

**Applies to:** `client.beta.messages.stream()` in the Anthropic Python SDK, with `resumption` enabled and the `resumption-2026-10-08` beta. Under these settings a response can stop in the middle of a content block.

## Symptom: a block is absent from `message.content`

Normally `content_block_stop` signals that a full ContentBlock has been accumulated in `event.content_block`, just as `message_stop` signals a full Message in `event.message`. A block that was cut off is different. Its event has `event.incomplete` equal to `True`, and `event.content_block` is an `incomplete_*` block, for example `incomplete_tool_use`. The message stores it in `incomplete_content`, so looking in `content` finds nothing.

## Symptom: output repeats after resuming the turn

Resuming makes the response repeat the output of the block that was cut off. The events for that repeated output have `replayed` set to `True`. Code that reads `.text_stream` never sees them, because the lens skips them.

Code that iterates events has to handle the repetition itself. The SDK yields a `text` event for each text `content_block_delta` (delta in `event.text`) and an `input_json` event for each JSON `content_block_delta` (delta in `event.partial_json`), both with the accumulated value in `event.snapshot`. A handler that appends every delta should check the flag first.

```python
async for event in stream:
    if event.type == "text" and not event.replayed:
        print(event.text, end="", flush=True)
    elif event.type == "content_block_stop" and event.incomplete:
        print("\ncut off:", event.content_block)
```